**Q: What counts as an adequate test for a behaviour change in the Anthropic Ruby SDK?**

The anthropic-sdk-ruby CLAUDE.md asks for a test that fails before the change and passes after it, which is worth saying in the PR, and that covers the beta twin when the code is shared. It warns about vacuous tests: a lookup table was once mostly deleted under a "covering" test that stayed green because its inputs took a default path. Pattern matching carries a similar trap, because only the pinned form compares values:

```ruby
assert_pattern { actual => ^expected } # compares
actual => expected                     # merely binds
```